How many examples belong in a prompt that asks Claude for a summary? The recommended floor is two, which means a prompt with a single example, or with none, falls short of the advice. The figure of at least 2 examples appears among the closing best practices of the Claude Cookbook guide "Summarization with Claude" (August 2024), which also has a part titled Multi-Shot Basic Summarization, where multi-shot refers to prompting with multiple examples.